**Which Fable version accepts `eu` on Amazon Bedrock?**

Only one does, according to Anthropic's prefix list for Amazon Bedrock. Claude Fable 5 (`anthropic.claude-fable-5`) and Claude Fable 5.1 (`anthropic.claude-fable-5-1`) stop at the `global` and `us` routing prefixes. The `jp` and `au` prefixes appear for no Fable model at all, although AWS can add prefixes during a model's life. That leaves `eu.anthropic.claude-fable-5-2` as the single `eu` inference profile ID in the family. It calls Claude Fable 5.2, which also takes `global` and `us`.